**I clicked Connect Claude account in Slack and got refused. What's wrong with my account?**

*I signed in fine, then the browser page wouldn't finish, and Claude sent me a DM saying "This workspace is connected to a different Claude organization." Is my account half-linked now?*

Nothing is half-linked. When Claude Tag refuses this connection, it leaves nothing connected. The message means the Claude account you signed in with belongs to one Claude organization, while your Slack workspace is paired with another. The browser page names that organization mismatch, and the DM reports the same problem. Claude Tag needs an account from the organization the workspace is paired with, so select **Connect Claude account** again and sign in with one of those.